**What do Checkatrade search results in Claude actually show?**

Using the Checkatrade plugin, Claude returns a ranked set of local tradespeople for the UK postcode and job that you described. The results carry star ratings, review counts and Checkatrade badges, which help with comparing one trade against another. They also include contact numbers and direct links to profiles, which let you get in touch. If you report a tripping fuse box, for example, you can weigh the ratings and number of reviews across the results, then phone a tradesperson or open their profile.